A construction project manager named Tobias captures some site meetings with Vibe Dot, some supplier calls with Vibe Bot, and a few conversations with the Vibe AI app. He wonders whether Claude can reach all three, or only one of them. According to its listing in the Claude marketplace, the Vibe AI plugin covers every one: it pulls from meetings and calls captured with Vibe Bot, Vibe Dot, or the Vibe AI app. The listing also names what it pulls from them, which is what was said, what was decided, and what was assigned. For Tobias that means the words spoken on a supplier call, the decision reached at a site meeting, and the tasks handed out are all within reach. The listing names only those three ways of capturing a meeting, so his conversations recorded by other means are not described as covered.